**Q: Our token endpoint and our APIs share one domain, and Claude Tag refuses the connection with "The allowed hosts can't include the token endpoint's host". Do we really have to stand up a second host?**

Not necessarily. A separate host is one of two fixes for this error in a Claude Tag authorization server connection:

* Put the token endpoint on a different host from the APIs that Claude will call, for example `auth.example.com` for tokens and `api.example.com` for the APIs.
* Use a token endpoint address with a folder of its own, like `/oauth2` in `https://auth.example.com/oauth2/token`.

The second option lets the **Allowed API hosts** list cover the endpoint's host, because the error is raised only when the host is covered and the address lacks its own folder.